A site reliability engineer lines up his coding sessions with server logs written in UTC. Each time he checks when Claude finished a turn, he converts the displayed time in his head.

Claude Code has settings that remove the arithmetic. Version 2.1.257, released September 1, 2026, added the "Time format" setting (`timeFormat`) and the `timeZone` setting. They control two displays: the clock shown at the end of a turn, and the timestamps in the transcript view.

Four kinds of format were offered:

- 12-hour
- 24-hour
- 24-hour UTC
- a strftime pattern, meaning a custom date and time format string

For matching server logs, the engineer picks 24-hour UTC. A colleague who wants a particular layout for dates and times can supply a strftime pattern instead.